Up to 1 hour can pass between a developer's Claude Code activity and the moment it appears in the organization's reported metrics. A session from the past half hour, for example, may not be counted yet when a report is pulled. The lag keeps results consistent, and in the Claude Code Analytics API, Anthropic's Admin API endpoint for daily usage data, it is known as data freshness.